**Q: I went looking for `client.beta.sessions.resources.create` since sessions and deployments both use `create`. Where did it go?**

That name isn't among the methods. In the Anthropic Python SDK, attaching a resource to a Managed Agents session is done with `add`: `client.beta.sessions.resources.add(session_id, **params)`. This beta method POSTs to `/v1/sessions/{session_id}/resources` and returns a `BetaManagedAgentsFileResource`.

To see what a session has attached, call `client.beta.sessions.resources.list(session_id, **params)`. Watch the types here, since they don't match what `add` returns: the list comes back as `SyncPageCursor[BetaManagedAgentsSessionResource]`. Both methods take the session ID as their first positional argument.

```python
resources = client.beta.sessions.resources.list(session_id)
```